**Thinking of archiving a Claude Managed Agents memory store over the holidays to freeze it, then switching it back on in January. Any catch?**

The catch is that you can't switch it back on, since archiving is permanent and there is no unarchive. An archived memory store blocks writes from then on.

New sessions can't reference it, so your January sessions couldn't use that store. Sessions that already exist continue running, but their writes don't reach the archived store, so a session that looks healthy is no sign that its writes are landing. Leave a production memory store unarchived unless you mean to retire it, and don't call `.archive()` on one as a cleanup step.